**I thought components in the claude-agent-sdk-demos email agent were strictly presentational. Is there really no way for one to reach the backend?**

There is a way. Presentation is their main job, but the UI State and Components Specification for the email agent in `anthropics/claude-agent-sdk-demos` lets components use backend operations through lifecycle hooks, if needed. The TypeScript interface for this is `ComponentContext`. It can read and write UI state (the persistent data components render), trigger an action by template ID and get back an `ActionResult`, send a notification, and write a log entry.

```typescript
interface ComponentContext {
  uiState: {
    get<T>(stateId: string): Promise<T | null>;
    set<T>(stateId: string, data: T): Promise<void>;
  };
  triggerAction(templateId: string, params: Record<string, unknown>): Promise<ActionResult>;
  notify(message: string, type?: 'info' | 'success' | 'warning' | 'error'): void;
  log(message: string, data?: Record<string, unknown>): void;
}
```